**Ticket: build the eligibility worksheet for end-customer ZDR**

**Context.** Our product runs on Claude Platform, and we intend to offer zero data retention (ZDR) to our customers, whom Anthropic calls end customers. Anthropic's eligibility check applies only to certain models. For those models it must be complete before we offer an end customer ZDR, and anyone who isn't eligible stays on standard data retention.

**Deliverable.** An internal worksheet with one row per company. The layout is ours and is not an API format.

| Column | Why it is there |
|---|---|
| Legal name | Required in the list of end customers we prepare |
| Primary domain | Required in the same list |
| Direct agreement with us? | No end customer is eligible without one |
| Criteria applied | Anthropic approved our criteria in writing, and we record which we used |
| Date | Part of the required record |
| Result | Part of the required record |
| On Anthropic's eligibility list? | Filled in for companies that don't meet the written criteria |

**Rules.**

1. Apply the approved criteria to every end customer.
2. When marking those who meet them, set the type to `policy`.
3. Check the remaining companies against Anthropic's eligibility list. The matching runs on our own systems.
4. A company is eligible when it has a direct agreement with us and either appears on the list or meets the approved criteria.
5. Don't start serving any other company with ZDR.

**Acceptance tests.** A company that is on the list but has no direct agreement with us comes out as not eligible. A company with an agreement that misses the written criteria but appears on the list comes out as eligible. A company with an agreement that fails both comes out as not eligible.